**Decision guide: will an existing tool receive Claude Platform traces?**

Developers can send OpenTelemetry (OTel) traces from Anthropic's Claude Platform to an observability tool in order to follow each step their agents take. These questions help establish whether a given setup fits.

**Does the tool accept a standard OTLP endpoint?** OTLP is the OpenTelemetry protocol. Any OpenTelemetry tool that accepts such an endpoint works with Claude's traces, so a yes here settles compatibility.

**Is the tool already receiving Claude Code or Cowork traces?** If so, it can serve double duty. Agents built on the Claude Platform can also show up there, in the same place as those existing traces.

**Where do the agent's traces originate?** The supported origins are Claude Managed Agents, the Messages API, and Anthropic SDKs, and the answer determines the next action. Managed Agents and the Messages API both depend on a destination set in the Claude Console. Anthropic SDKs, by contrast, export automatically.

As an illustration, consider a team that views its Claude Code traces in an OTel tool and has just built an agent on Claude Managed Agents. That team would add a destination in the Claude Console, and the new agent's traces could then be read next to the Claude Code ones.